**`validate_regex`**

`validate_regex` is the Python function that scores regular expression output in the code grader of the Claude Academy course "Claude with Google Cloud's Vertex AI". It strips the model's text and compiles it with `re.compile` from the `re` module. Compilation without error returns 10, and an `re.error` exception returns 0.

```python
import re

def validate_regex(text):
    try:
        re.compile(text.strip())
        return 10
    except re.error:
        return 0
```